Failures of Claude API requests differ in how much is known about them. Some responses carry a precise error code, some are best told apart by HTTP status, and some failures produce no response whatsoever. The SDKs let code react to each case separately and then fall back to a catch-all for the remaining error responses. In Python, examples of these four kinds are `anthropic.EnforcedSpendLimitReachedError` (a code), `anthropic.RateLimitError` (status 429), `anthropic.APIConnectionError` (no response) and `anthropic.APIStatusError` (the rest). Install the latest SDK version before relying on them.